The Enterprise Admin Console is an optional web console that Anthropic released in beta for organizations running Claude Desktop on third-party clouds. Anthropic announced it in a changelog entry dated September 8, 2026, which said that admins of those Claude Desktop deployments can now manage the app from the console. The entry is filed under the Claude product, the Desktop surface and the API account type, and it is addressed to IT staff and admins.